A developer may want a fast, inexpensive Claude model to handle a request while still getting strategic guidance from a more intelligent model partway through generation. The Claude API supports this pairing with a server-side feature. The cheaper model takes the role called the executor, and the stronger model takes the role called the advisor. The feature that connects them is the advisor tool, which is in beta and is added to a request as a tool definition.